An administrator whose users sign in to Claude for Excel, PowerPoint, Word, and Outlook (Claude for M365) directly with their Claude accounts picks a tool according to the goal. For chargeback, which draws on spend by seat and by surface, the choice is a CSV export of Team or Enterprise plan usage from the usage analytics dashboard in the admin console. For feeding usage aggregates into the company's BI or reporting pipeline, the choice is the Claude Enterprise Analytics API. Neither applies to connections made through a third-party platform such as Amazon Bedrock or an LLM gateway.